**Claude Opus 5.5 gave me a 400 error on the Claude API when I sent `computer_20251124`. So that model can't use the older computer use tool anywhere, right?**

It can on Amazon Bedrock. On the Claude API, Claude Opus 5.5 takes only the `computer_toolset_20260801` toolset and answers earlier versions with a 400 error, which is what you saw. On Bedrock, these five models also accept `computer_20251124`, a beta tool version:

- Claude Fable 5.2
- Claude Mythos 5.2
- Claude Opus 5.5
- Claude Sonnet 5.5
- Claude Haiku 5.5

The beta value `computer-use-2025-11-24` is still required on each request. It normally travels as a beta header, but Bedrock's InvokeModel API expects it in the request body's `anthropic_beta` array.